`billing_policy` can stay in a request body that you send to the Claude API's `/v1/messages/count_tokens` endpoint. Linked billing, the beta Claude Platform OAuth feature in which you choose per request whether you or a linked customer pays, has no rule that the field must come out before counting. The token counting endpoint simply ignores it. Keep the `user-profiles-billing-2026-10-01` beta header on the counting request too, because the field is accepted only when that header is present.